**What is the Firecrawl thing in the Claude plugin marketplace?**

Firecrawl is a plugin in the Claude plugin marketplace that brings web scraping, crawling and search directly into Claude Code. Its listing describes the purpose as turning any website into clean, LLM-ready markdown or structured data, meaning page content in a form a language model can work with. Once it is installed, you can reach these web capabilities from inside a Claude Code session, either through slash commands such as `/firecrawl:scrape` or by asking Claude in conversation. The listing's tagline sums it up as "Scrape, search, crawl, and map the web with a single command."